**How did using Claude change the way Quantium builds software?**

According to Justin Spratt, Quantium's Executive, AI Partnerships, the company's development lifecycle had become spec-driven rather than waterfall. He told Anthropic that the shift "has come directly from how our engineers work with Claude day to day." Spratt made the remark while describing the internal Claude footprint at the Australian AI and data analytics firm, where Claude Enterprise had been rolled out to all 1,200 employees and 600 of them, including data scientists, engineers, consultants and back office staff, were on Claude Code.